**The `running` status can outlast the agent**

`running` is a session status in Claude Managed Agents (beta), and with async tools it is weak evidence of agent activity. In such sessions the agent makes tool calls from short scripts that it writes. A model refusal or an error can stop the agent while those scripts stay open, and the open scripts can hold the session in `running`. A client has to handle this case instead of reading the status as proof that the agent is at work.